**Questions and answers: finding authoritative details on Claude Sonnet 5**

*A teammate asked how Claude Sonnet 5 was evaluated for safety. What should I send?*
Send the system card, found at https://www.anthropic.com/claude-sonnet-5-system-card. That document covers both the safety evaluations of Claude Sonnet 5 and the deployment decisions for the model.

*Can I see the instructions that Claude Sonnet 5 works under on claude.ai?*
Yes. Anthropic publishes the system prompt that Claude Sonnet 5 uses on claude.ai and in the Claude apps. It sits among the Claude Platform release notes, at https://platform.claude.com/docs/en/release-notes/system-prompts/claude-sonnet-5. The system card is a separate document with a different subject.

*I know the input and output prices of Claude Sonnet 5. Where are the caching and batch rates for all models?*
The Claude Platform Pricing page holds the full list, with prompt caching rates and batch discounts included. Its address is https://platform.claude.com/docs/en/about-claude/pricing. For Claude Sonnet 5 itself, a 5-minute cache write costs $2.50 per million tokens and a 1-hour cache write costs $4 per million tokens.

*My code review mentioned aliases and pinned snapshots. Where are those explained?*
Read "Model IDs and versioning" at https://platform.claude.com/docs/en/about-claude/models/model-ids-and-versions, which describes how Claude model IDs, aliases and pinned snapshots work. The ID for Claude Sonnet 5 depends on the platform. It is `claude-sonnet-5` on the Claude API, Microsoft Foundry and Claude Platform on AWS, and it is `global.anthropic.claude-sonnet-5` on Amazon Bedrock (bedrock-runtime).